**Maintenance note: effort on Claude Opus 4.5**

Claude Opus 4.5 is a special case among models that accept the effort parameter. It is the only model limited to extended thinking that supports effort. A team maintaining an Opus 4.5 integration should understand which setting does what.

The `thinking` parameter determines whether Claude reasons in thinking blocks ahead of its answer. The `effort` parameter determines the amount of work spent on the full response. For models running in adaptive thinking mode, effort also steers how often and how deeply Claude thinks. Claude Opus 4.5 has only extended thinking, and there effort operates together with `budget_tokens`, the thinking token budget.

Tuning takes two steps, in this order:

1. Choose the effort level that fits the task.
2. Size `budget_tokens` according to the depth of reasoning the task requires.

The model's lifecycle also affects planning. Anthropic-operated platforms have deprecated Claude Opus 4.5. Partner-operated platforms decide their own retirement schedules, so a deployment on a partner platform should follow that partner's dates.

When the integration moves to another model, state the effort level explicitly in the new configuration. Default levels vary from model to model, and a good starting point depends on the model as well as the workload. Test the new setting on the application's own tasks before deploying it, because effort levels affect different task types differently.